Greenhouse growers chat with a crop advisor written in Python, and a soil-sensor lookup becomes possible only after the grower mentions a bed. The developer wants the exact Messages API call for introducing it mid-chat.

Call `client.beta.messages.create` with the beta header `inline-tools-2026-09-15`, and append a system message whose `tool_addition` block wraps the definition in a `tool_definition` object:

```python
client = anthropic.Anthropic()

response = client.beta.messages.create(
    model="claude-opus-5-6",
    max_tokens=1024,
    betas=["inline-tools-2026-09-15"],
    tools=[{
        "name": "get_weather",
        "description": "Get the current weather for a location.",
        "input_schema": {
            "type": "object",
            "properties": {"location": {"type": "string"}},
            "required": ["location"],
        },
    }],
    messages=[
        {"role": "user", "content": "Is bed 4 too dry?"},
        {"role": "system", "content": [{
            "type": "tool_addition",
            "tool": {
                "type": "tool_definition",
                "definition": {
                    "name": "read_soil_sensor",
                    "description": "Read soil moisture for a bed.",
                    "input_schema": {
                        "type": "object",
                        "properties": {"bed": {"type": "string"}},
                        "required": ["bed"],
                    },
                },
            },
        }]},
    ],
)
```

From that message onward, `claude-opus-5-6` can call `read_soil_sensor` through a `tool_use` block, just as it would call `get_weather`. This beta runs on the Claude API, Claude Platform on AWS, Claude Models on Google Cloud (Anthropic managed) and Microsoft Foundry.